Three requests about Zoom come from the same confusion over meeting links and embedded meetings. One asks "Can I use the `join_url` inside Meeting SDK?", another says "Join meeting via API", and a third says "Generate Zoom Meeting URLs server-side". The partner-built Zoom plugin for Claude, found in the knowledge-work-plugins GitHub repository from Anthropic, regards this confusion as high-frequency and gives it a use-case guide of its own. That guide is titled "Meeting Links vs Embedding (REST `join_url` vs Meeting SDK)".